An administrator at a logistics firm uploads new files for the dispatch team's Plugin and gets a successful response, yet the dispatchers say nothing has changed for them. He had taken the success to mean that the new files were live.

In the Claude Plugins API, available only to Claude Enterprise organizations, Create Plugin Version (`POST /v1/organizations/plugins/{plugin_id}/versions`) makes the uploaded version the one served to organization members, with one exception: if the Plugin's served version has been pinned, the upload does not replace it. A pin would explain what the dispatchers see.

The response cannot settle the question, because it returns only the stored version as a `PluginVersion` object. To learn which version members actually receive, he reads the Plugin itself back after the upload and checks the version that it serves.